**Decision guide: does your team need a Claude Code self-hosted environment?**

Cloud sessions in Claude Code, meaning sessions that run away from the developer's machine, execute on Anthropic's infrastructure unless you direct them elsewhere. A self-hosted environment moves their execution to infrastructure that your organization operates, inside your network, while developers keep the same experience apart from the feature's limitations and known issues. Work through these questions in order.

**Does Claude Code run only on developers' own machines?** Then self-hosted environments give you nothing to configure.

**Do you want Claude Code on your own always-on machine, driven from other devices?** That is the job of Remote Control, which is also available on Pro, Max, and Ultra plans.

**Which plan is the organization on?** Self-hosted environments are a public beta for Team and Enterprise organizations, and they are off by default.

**Is Zero Data Retention enabled, or is the HIPAA configuration applied?** Either one makes self-hosted environments unavailable to the organization.

**Where does the code live?** Sessions check out repositories from GitHub or GitHub Enterprise Server. Another git host works for sessions started from the terminal with an `--environment` dispatch, which has its own requirements.

**Are you hoping to reduce Claude Code usage?** Supplying the compute doesn't change how usage is counted. A session in a self-hosted environment consumes the organization's Claude Code usage the same way as a session in an Anthropic-hosted environment.

A Team or Enterprise organization that clears the eligibility and repository questions, and that wants cloud sessions executing on its own hosts, is the audience for this feature.